Graph, LaunchNotes' developer productivity product, "functions as an ETL platform with Claude managing the data pipelines," according to CEO Tyler Davis in Anthropic's LaunchNotes case study. ETL stands for extract, transform, load. Davis gave an example: when an engineering manager asks for sprint analysis, Graph creates a pipeline that pulls data from Linear and GitHub, processes it, and delivers meaningful results.